**Go SDK, Managed Agents: how to see what's attached to a session?**

Call `client.Beta.Sessions.Resources.List` with the session's ID and an empty `anthropic.BetaSessionResourceListParams{}`. A resource is something attached to a Managed Agents session, such as an uploaded file, and this beta call in the Anthropic Go SDK returns the ones on that session.

```go
listed, err := client.Beta.Sessions.Resources.List(ctx, session.ID, anthropic.BetaSessionResourceListParams{})
if err != nil {
    panic(err)
}
for _, entry := range listed.Data {
    fmt.Println(entry.ID, entry.Type)
}
```

The returned value wraps the entries, so range over `listed.Data` and not over `listed` itself. Every entry carries an `ID` that identifies the resource and a `Type` that says what kind of resource it is.